**Our internal CA expires in about two months and it's the one our Claude Enterprise MCP tunnel runs on. Setup now refuses it. Revoke it and start fresh, right?**

Don't revoke it here. When setup reports `the CA that you supply is not usable` because your certificate authority (CA) can't issue a server certificate for the certificate's full 90 days, and that CA is the one in use, leave it alone at this point and follow the procedure to replace your own CA. Revoking a CA makes requests fail immediately on any install that still uses it.

Other refusals go differently. If setup names some other requirement and meeting it takes a new CA, add the new CA to the tunnel before you supply it.